**Comparing the AirOps plugin's tools by verb**

The AirOps plugin listed in the Claude marketplace on claude.com has twelve tools. Every tool name starts with one of three verbs, `list`, `get` or `query`, followed by the thing it refers to. Sorting the names by that verb shows how the set is distributed across subjects.

| Subject | `list_` tools | `get_` tools | `query_` tools |
|---|---|---|---|
| Workspaces | `list_workspaces` | none | none |
| Brand Kits | `list_brand_kits`, `list_brand_kit_competitors` | `get_brand_kit` | none |
| Personas | `list_personas` | none | none |
| Topics | `list_topics` | none | none |
| Prompts | `list_aeo_prompts` | `get_prompt_answers` | none |
| Analytics | none | none | `query_analytics` |
| Pages | `list_pages` | `get_page_details`, `get_page_prompts` | none |

Seven of the twelve names begin with `list_`, four begin with `get_`, and only `query_analytics` begins with `query_`.

Brand Kits and pages each have three tools, but the balance differs. The Brand Kit group has two `list_` tools and one `get_` tool, while the page group has one `list_` tool and two `get_` tools. Workspaces, personas and topics each have a single `list_` tool and no matching `get_` tool. For prompts, AirOps pairs `list_aeo_prompts` with `get_prompt_answers`, and `get_page_prompts` mentions prompts as well, although it sits with the page tools at the end of the plugin's list.